An issue that stops a launch in one sector or jurisdiction can be routine somewhere else, so severity should be set only after researching the regimes that govern a product's sector, audience and jurisdictions. The review categories themselves stay stable and serve as framing concepts. This approach comes from Anthropic's launch-review skill in the claude-for-legal product-legal plugin, which supplies a default framework of 8 categories for teams that have not defined their own.